After a morning on one client's supplier contract, an associate at a small firm has to pick up another client's renewal and wants to be certain the right file is in play. The matter-workspace skill of the commercial-legal plugin (repository anthropics/claude-for-legal) handles this with `switch`, followed by the slug, the matter's short name:

```
/commercial-legal:matter-workspace switch zenith-renewal
```

First the skill checks that `matters/zenith-renewal/matter.md` exists. If it is missing, the skill offers `/commercial-legal:matter-workspace new <slug>` so that the matter can be created. If the file is there, the skill edits the `Active matter:` line in the practice-level CLAUDE.md, the plugin's practice profile, to read `Active matter: zenith-renewal`. That line is the single source of truth for the active matter. Last, it displays the summary from matter.md, which lets the associate confirm that this is the matter he meant.